**Half our backend is Go and half is Java. How does each Anthropic SDK get pointed at Amazon Bedrock, and where do the credentials come from?**

In both setups below, credentials come from the default AWS credential provider chain, so no keys appear in code. Go passes an option from the package `github.com/anthropics/anthropic-sdk-go/bedrock` to `anthropic.NewClient`:

```go
client := anthropic.NewClient(
	bedrock.WithLoadDefaultConfig(context.Background()),
)
```

Java sets a backend, the class `com.anthropic.bedrock.backends.BedrockBackend`, on the client builder:

```java
AnthropicClient client = AnthropicOkHttpClient.builder()
    .backend(BedrockBackend.fromEnv())
    .build();
```

One caution applies to Claude models numbered 4.6 or lower, such as Claude Opus 4.6. The latest SDK version sends API version `2026-10-21` by default, which those models don't support on Bedrock, and requests can return a 400 error. For them, pin the SDK version you use today.